**Going back from your own launcher script to the one Claude Code manages**

If you replaced the Claude Code launcher on macOS or Linux with a script and now want Claude Code to control it again, the fix is a symlink to an installed version.

1. Save a copy of `~/.local/bin/claude` in a different folder if the script matters to you, because step 3 destroys the original.
2. See which versions are available with `ls ~/.local/share/claude/versions/`.
3. Link one of them, replacing `VERSION` with a listed number:

```bash
ln -sfn ~/.local/share/claude/versions/VERSION ~/.local/bin/claude
```

4. Check with `claude doctor` that no launcher warning remains.